`gcloud auth login` and `gcloud init` are the two ways to sign in the gcloud CLI itself, which you need to do if you've just installed it. When setting up Claude Models on Google Cloud (Anthropic managed), this login is required by the command that grants your account the IAM role `roles/claude.user`. Either command works:

```bash
gcloud auth login
```

```bash
gcloud init
```

This login is not Application Default Credentials (ADC). The SDK client uses ADC, which is a separate sign-in done in a later step.